# Handover note: restarting a Claude API project paused in January 2026

*Written April 15, 2026, for the engineer taking over.*

**Model IDs that now fail on the Claude API.** Two IDs in our config were retired on February 19, 2026. All requests to `claude-3-7-sonnet-20250219` (Claude Sonnet 3.7) began returning errors, and Anthropic recommended Claude Sonnet 4.6. Calls to `claude-3-5-haiku-20241022` (Claude Haiku 3.5) began failing on the Claude API, although the model remained on Amazon Bedrock and Google Cloud, and the recommended upgrade was Claude Haiku 4.5. The External Researcher Access Program let researchers request ongoing access.

**Model IDs with a deadline.** Yesterday, April 14, Anthropic deprecated two more, with retirement on the Claude API scheduled for June 15, 2026:

| Current ID | Recommended target |
|---|---|
| `claude-sonnet-4-20250514` (Claude Sonnet 4) | Claude Sonnet 4.6 |
| `claude-opus-4-20250514` (Claude Opus 4) | Claude Opus 4.8 |

**Streaming speed.** Our interface discards extended thinking text. A `display` field launched on March 16, and setting `thinking.display: "omitted"` returned thinking blocks whose `thinking` field was empty, for faster streaming. The `signature` stayed in place for multi-turn continuity, and the bill did not change.

**AWS option.** On April 7 the Messages API reached Amazon Bedrock as a research preview, through the Claude in Amazon Bedrock (`bedrock-mantle`) endpoint `/anthropic/v1/messages`. Its request shape matched the first-party Claude API, and it ran on AWS-managed infrastructure with zero operator access. The launch covered `us-east-1`, with access requested through an Anthropic account executive.

**Tooling.** The `ant` CLI, a command-line client for the Claude API, launched on April 8. It offered quicker interaction with the API, integrated natively with Claude Code and allowed API resources to be versioned as YAML files.